The context window of an agent equipped with Agent Skills fills in a set order. First comes the agent's core system prompt. Short snippets from each Skill, such as bigquery, docx, nda-review, pdf, pptx and xlsx, are appended to it, and the conversation follows. Full instructions are absent at the start. They enter only when Claude, on a supported model like `claude-opus-5`, decides to read `SKILL.md` with Bash, and they appear as the stdout of that tool result.